The Claude API switched off Wei's trace export after a long collector outage at her manufacturing company. The collector is healthy again, and she asks whether she has to register everything from scratch. A colleague's cleanup script also sent a second "off" command in the meantime, and she fears it overwrote the recorded cause.

Neither concern applies. For a telemetry destination, an OpenTelemetry destination registered for the organization, every automatic disable is reversible with an update that sets `state` to `enabled`:

```
POST /v1/organizations/telemetry_destinations/{destination_id}
```

This holds for all three automatic reasons: `sustained_failure`, `invalid_address` and `redirect`. As for the script, an update that sets `disabled` on a destination that is already disabled keeps its reason. A destination disabled with `sustained_failure` still shows `sustained_failure` after such an update, and does not switch to `caller`.